**Q: How do I give a Managed Agents agent my own files to work on?**

Upload the files and mount them in the session's sandbox, the environment where the agent does its file work. Claude Managed Agents, which is in beta, supports adding files this way so that the agent can read and process them.

That covers files going in. For files coming out of a session working on an outcome (a defined end result graded against a rubric), the agent writes to `/mnt/session/outputs/` inside the sandbox. You retrieve those deliverables by listing files through the Files API with the session ID as `scope_id`, which requires the `managed-agents-2026-04-01` beta header, and then downloading them by ID.